**One block, two types: converting from response to request in C#**

Blocks received from a beta Claude API call and blocks sent in a beta request have separate, non-assignable types in the Anthropic C# SDK. A developer who looks for a `.ToParam()` helper on a received block will find none in C#. The route between the types runs through JSON: read the `Json` property of the `BetaContentBlock` taken from `BetaMessage.Content`, and construct the request type from it. The resulting expression is `new BetaContentBlockParam(block.Json)`.

```csharp
BetaContentBlock received = resp.Content[0];
var toSend = new BetaContentBlockParam(received.Json);
```